Listing a skill such as `xlsx` in `container` is not enough for a Claude API Skills request (beta). A Skill bundles instructions with executable code, and files are created by running code, so the request also has to supply a tool for that purpose. According to the Claude Cookbook's October 14, 2025 Skills tutorial, what must appear in `tools` is the code execution tool. These two Anthropic Python SDK arguments to `client.beta.messages.create()` go together:

```python
container={"skills": [{"type": "anthropic", "skill_id": "xlsx", "version": "latest"}]},
tools=[{"type": "code_execution_20250825", "name": "code_execution"}],
```